Answering `no` is the right move whenever Terraform proposes the wrong counts on the first apply for a Google Cloud bucket in Enterprise Frontier Safeguards (beta) customer-owned storage. Overwrite `customer-bucket-setup-gcs.tf` with a newly downloaded copy, then repeat `terraform init` and `terraform apply`. A mismatch that persists goes to your Anthropic account team. The one summary that earns a `yes` is `Plan: 42 to add, 0 to change, 0 to destroy.`